`accessibility-review`, `user-research` and `design-handoff` are skills in Anthropic's Design plugin from `anthropics/knowledge-work-plugins`, which means that they are domain knowledge Claude uses automatically when relevant. `accessibility-review` audits both designs and code for WCAG 2.1 AA compliance. `user-research` plans, conducts and synthesizes user research, including interviews, surveys and usability testing. `design-handoff` creates comprehensive developer handoff documentation from designs.